**Integration test plan: error handling against the transparency log endpoints**

This plan exercises a client of the Access Transparency transparency log (beta), the signed event log served by the Compliance API under `https://api.anthropic.com/v1/compliance/transparency_log/`. The baseline request carries a Compliance Access Key in `x-api-key` plus an `anthropic-version` header. Each case changes one thing.

| Change | Expected status |
| --- | --- |
| `anthropic-version` empty, or an unavailable version | `400` |
| Compliance API not enabled | `400` |
| Compliance API enabled for your organization but not its parent, with a key covering the whole parent | `400` |
| Unknown query parameter, or a bad value for one of the endpoint's own | `400` |
| Malformed `organization_id` | `400` |
| Parent-organization key, `organization_id` left out | `400` |
| Invalid, deactivated or expired key | `401` |
| Key without the required scope | `403` |
| No key sent | `404` |
| Key that is neither a Compliance Access Key nor a Console Admin API key | `404` |
| Valid key, position not available or no readable log | `404` |

**Passing cases.** `organization_id` selects the one organization whose log is read. Confirm success with both accepted spellings, the `org_...` tagged ID and the UUID. An organization-level key should pass with the parameter absent or set to its own organization, the only value it may name. A parent key should pass when it names one enrolled child.

**Simulated cases.** Mock a `429` and assert that the client waits as `retry-after` directs; the limit is the Compliance API's own, shared per parent organization. Mock a `503`, meaning temporary unavailability, and assert backoff.

**Parsing.** Check that failures are read as the standard Compliance API JSON error envelope on all six endpoints, including those whose successful responses are text or binary.

**Do not test for** differences among out-of-scope, nonexistent and not-yet-created logs. Their `404` responses are indistinguishable by design.